**Controlling when Claude Code compacts on its own**

Claude Code compacts a conversation automatically once the context window fills to a certain point, called the auto-compact window. From v2.1.221 onward you can change that point with `/autocompact`. Your choice takes effect in the session you're in and is also stored in user settings.

```
/autocompact 500k
```

The line above sets a token size. Passing `auto` restores the window tuned for your model, and running the bare command shows the present window in a dialog.